As players advance in a text-based cooking game, the backend unlocks new actions by adding entries to the tool list in the middle of a session. It returns the model's reasoning blocks on each turn. Since the move from Claude Opus 5.5 to Claude Fable 5.2, requests fail with a 400 error right after an unlock.

Each Claude Fable 5.2 request gets a prefix check. The check fails when `system`, `tools` or earlier messages change mid-conversation and thinking blocks are then sent back, and the failed request receives a 400 error. Here the growing `tools` list is the trigger. Keeping `tools` the same for the whole session removes it, and the same stability is needed for the system prompt and past messages. Code that builds its own `messages` array should be tested for such changes before switching to `claude-fable-5-2`.